When a person is missing from a Common Room workspace yet turns up in Prospector, the data Claude searches by name and company for such people, the result is a brief write-up. It gives the person's role and company, then the company's employees, sub-industry, technologies and location, limited to returned fields. The closing line asks, "Want me to save [Name] as a contact in Common Room?" The contact-research skill in the Common Room plugin (anthropics/knowledge-work-plugins) heads this output "[Name] — Prospector (not in your workspace)".